**srt on Windows: can my session's config re-open a protected path if I grant its parent folder?**

No. In the Windows (alpha) profile read grant of Anthropic Sandbox Runtime (srt), protected paths are the places that hold credentials, keys or tokens, and a session cannot grant read access to one, to anything inside one, or to any directory above one. The order of operations matters too: the deny for the sandbox group is written first, before anything is granted. Where the commonest of these directories do not exist yet, srt creates them empty so that they can carry the deny.